**Which identifier do Claude Tag transcripts use for a Slack channel?**

I'm about to destroy a channel resource in Terraform and want to save a few useful threads first. My config only has Slack's channel ID, `C0123456789`.

Transcripts name the channel by its agent ID, so that is the identifier you need when working out which ones belong to this channel. Export whichever transcripts you must keep before the `terraform apply` that destroys the `anthropic_beta_claude_tag_slack_channel` resource. That apply removes the channel from Claude Tag and deletes its sessions, memory, settings, and other Claude Tag data, with no way to reverse it. The Terraform resource calls the Claude Tag API, which is in beta and open to Claude Enterprise organizations only.